**Q: I wanted each poll to hang for 30 seconds so my self-hosted Managed Agents poller makes fewer requests. Can I set `block_ms` to 30000?**

No. The work poller, the SDK helper that claims sessions from a self-hosted environment's queue in Managed Agents (beta), accepts `block_ms` values between 1 and 999 only. The option is the number of milliseconds that a single poll waits for work to arrive before it returns. Python calls it `block_ms`, TypeScript `blockMs`, and Go `BlockMs`.

If you leave it unset, you get a 999ms long-poll, which is already the top of the allowed range. You don't need a longer value to keep waiting for work, because the helper polls again automatically after each poll returns.